Owen looks after the nightly jobs at a furniture retailer. He wants each job report to include the web address where Claude's answers for that bulk run are found, and he needs to know what the address looks like to check that his report is right.

For the Message Batches API, that address is the batch's `results_url` field. In the Claude Cookbook's tutorial of October 8, 2024, an ended batch's value has the form `https://api.anthropic.com/v1/messages/batches/{batch_id}/results`, for example `https://api.anthropic.com/v1/messages/batches/msgbatch_011FAkvqkL8pEskdyS3xdmNW/results`. The field is `None` while the batch is `'in_progress'`, so Owen should record it only after `processing_status` reads `'ended'`. To read the answers, the tutorial passes the batch ID to the `results` method in the Python SDK's beta namespace.

```python
import anthropic

client = anthropic.Anthropic()
batch = client.beta.messages.batches.retrieve(batch_id)
if batch.processing_status == "ended":
    print(batch.results_url)
    for result in client.beta.messages.batches.results(batch_id):
        print(result.custom_id)
```